**Q: Is the missing `IDisposable` in `ZoomSDKInterop.cs` just a WinForms problem? I'm on the WPF Zoom Video SDK sample, so I figured I was clear.**

WPF has it too. The production quality review in the Zoom plugin's "UI Integration Guide for Zoom Video SDK Windows" (Anthropic's knowledge-work-plugins repository) finds the missing `IDisposable` pattern in `ZoomSDKInterop.cs` in both ZoomVideoSDK.WinForms and ZoomVideoSDK.WPF, rates it medium severity in each, and prescribes the same fix for both, which includes adding a `~ZoomSDKInterop()` destructor. Among the WinForms findings, the review separately raises a low-severity point about null checking after `Cleanup`: add a `_sdkManager != null` check before events.